**Decision guide: which part of Employment Legal handles ongoing work?**

The Employment Legal plugin for Claude comes with the `leave-tracker` agent and a set of skills that includes `hiring-review`, `handbook-updates`, `expansion-kickoff`, `expansion-update`, `customize` and `cold-start-interview`. Three of these components deal with matters that are already in motion, and the questions below point to the right one.

**Does one setting in the employment practice profile need to change?** Choose `customize`. It guides the user through adjusting a single item, such as risk posture, escalation contacts or jurisdictional footprint. Re-running the whole cold-start interview, which is the plugin's setup step, is not needed for that kind of change.

**Has an international expansion project moved forward?** Choose `expansion-update`. It brings the status of an in-progress project up to date. The skill works out again what has become unblocked, calls out overdue items and surfaces the priorities that come next. A country for which planning has not yet started calls for `expansion-kickoff` instead.

**Are employees out on leave with hard legal deadlines attached?** That situation falls to `leave-tracker`, an agent that runs weekly, monitors open leaves and fires decision-point alerts. Its coverage includes these categories:

- FMLA (Family and Medical Leave Act) leave
- State equivalents, for example CA CFRA (California Family Rights Act) and NY PFL (New York Paid Family Leave)
- USERRA (Uniformed Services Employment and Reemployment Rights Act) leave
- ADA (Americans with Disabilities Act) leave as accommodation